An engineer at a construction company writes a nightly report that assigns claude.ai chats to building sites. One chat carried a site label last week and now shows nothing, and his `null` check never fires.

The check never fires because the `tags` field, which the Compliance API for Claude Enterprise returns from List chats and Get chat messages, is never `null`. An untagged chat has the empty object `{}`. A chat also has `{}` in cases such as these: it is in a project, it is deleted so that `deleted_at` is set, or its organization isn't eligible for tags.

His report should test for an empty object and then look at the chat's state. If someone moved the chat into a project, `tags` stays empty and never holds the project's tags. Should the chat later move out of the project, its own tags appear in `tags` again.